**Local and remote session transcripts compared**

The Claude Compliance API has separate endpoints for local sessions (run on a user's machine) and remote sessions (run in the cloud). Transcripts of both kinds hold three things only: user prompts, assistant responses, and tool activity. The table shows what is left out.

| Element | Local transcript | Remote transcript |
| --- | --- | --- |
| Thinking blocks | Omitted | Omitted |
| Images and other binary content | Omitted; a placeholder `text` block marks the spot | Omitted |
| Tool definitions | Omitted | Omitted |
| MCP server configuration | Omitted | Omitted |

Local transcripts have two further omissions. Their `text` blocks carry no citation metadata, and a marker message stands in for the system prompt.

The two kinds also differ in which whole sessions are absent.

**Local sessions.** A session for which zero data retention is in effect is not included. In an organization with HIPAA readiness enabled, local sessions from products other than Cowork and Claude Code are not included either.

**Remote sessions.** Once a remote session has been deleted it is no longer listed, and its messages endpoint returns 404. Chats that users delete in claude.ai are handled another way: their content is not returned, but they remain listed with `deleted_at` populated. A Claude Code cloud session, which runs on cloud infrastructure instead of the user's machine, comes back from the remote session endpoints only when it belongs to a project in the new projects experience. Other Claude Code cloud sessions are outside the Compliance API, as is Claude Code usage authenticated with a Claude Console Developer API key or run through any cloud platform.